# Questions and Answers on the Bio-Research Plugin's nf-core/rnaseq Reference

**Where is this reference, and which version does it cover?**
It is a page in the nextflow-development skill of the Bio-Research plugin, within Anthropic's knowledge-work-plugins repository on GitHub. The page is written for nf-core/rnaseq version 3.22.2.

**What does the page say about upgrading?**
Its note on new versions asks the reader to check the nf-core/rnaseq releases page on GitHub for breaking changes and to update the version in the page's commands.

**Which parameters have defaults?**
The `--aligner` parameter defaults to `star_salmon`, with `star_rsem` and `hisat2` as the other options. Both `--skip_trimming` and `--skip_alignment` default to false. No default is listed for `--genome` or for `--pseudo_aligner`.

**What do the two skip parameters do?**
Adapter trimming is left out with `--skip_trimming`. With `--skip_alignment`, the run performs pseudo-alignment only.

**When is `--pseudo_aligner` used?**
The page says to set it to `salmon` for pseudo-alignment only.

**Which named genomes does the page list?**
For `--genome` it gives `GRCh38`, `GRCh37`, `mm10` and `BDGP6`.

**How is a custom reference supplied?**
The genome FASTA file goes to `--fasta` and the annotation file to `--gtf`:

```bash
--fasta /path/to/genome.fa \
--gtf /path/to/annotation.gtf \
--star_index /path/to/star/  # Optional, builds if absent
```

**Must a STAR index be prepared in advance?**
It need not be. The `--star_index` parameter is optional, and when no pre-built index for the STAR aligner is given, the pipeline builds it.